**Post-incident review: ticket labelling stopped after a switch to Claude Fable 5.1**

**Summary.** Our support pipeline labels each ticket with a category and a priority through the Claude API. After we changed the model from Claude Fable 5 to Claude Fable 5.1, labelling requests failed until we removed one setting.

**Background.** The pipeline defined a tool named `label_ticket` that no code ever executed. It existed so that we could read JSON out of the call's arguments, and we compelled the call with this `tool_choice`:

```json
{"type": "tool", "name": "label_ticket"}
```

**What we saw.** Requests returned a 400 carrying this message:

```
tool_choice: type "tool" and "any" are not supported for this model.
```

**Dead ends.** Switching to `{"type": "any"}` changed nothing, as the message names both values. Moving the backlog to Batches was no workaround either, and neither was our `count_tokens` step exempt: the rejection covers both.

**Cause.** Requiring a tool call through `any` or `tool` is called forced tool use, and whether it is accepted depends on the model. Claude Fable 5 and Claude Opus 5 take both values, which explains why the old configuration ran. Claude Fable 5.1 and 5.2, Claude Mythos 5.1 and 5.2, Claude Opus 5.5 and 5.6, and Claude Sonnet 5.5 and 5.6 refuse them.

**Resolution.** Because the forced call served only to extract JSON, we deleted `label_ticket` and moved to structured outputs, which are configured through `output_config.format`. That feature is the replacement for this pattern on models that reject `any` and `tool`.

**Follow-up.** Before each future model change, we search regular, token-counting and batch requests for forced `tool_choice` values.